`timeout`, an integer field in the Snowflake SQL API v2 request body, sets the maximum statement execution time in seconds. A statement that exceeds it is cancelled with `408`. The default is the account's `STATEMENT_TIMEOUT_IN_SECONDS`, and `0` selects the maximum of 604800 seconds. The snowflake-api skill's reference in Anthropic's claude-tag-plugins repository notes that the field is independent of the fixed window of about 45 seconds during which the POST blocks before falling back to `202`.

```json
"timeout": 45
```